**When the C# client for Claude retries a request, how long does it pause first? Does it fire again instantly?**

It pauses, and the length comes from one of two places. If the failed response carries a `retry-after` header, the Anthropic C# SDK waits for as long as that header specifies before making the next attempt. Otherwise it falls back to a short exponential backoff.

Say a call to `client.Messages.Create` comes back with 429 Too Many Requests and a `retry-after` value. The SDK holds off for that period and then tries again. When there is no such header to follow, the backoff sets the delay. By default this happens at most twice per call, since the SDK retries up to two times.